**`No LLM gateway`: what the message means**

`No LLM gateway` on a Claude Code background session means the session didn't get your gateway `ANTHROPIC_BASE_URL`, so its requests fail. Claude Code withheld the value because you dispatched, woke, or restarted the session from a directory other than the folder that the message names. Two examples are dispatching into a repository with `@<repo>` and waking a stopped session by running `claude attach` from another directory. Background sessions are managed in agent view, a research preview feature opened with `claude agents`.